An owner of a small company who wants to bring AI into research, customer data work, or daily operations without drifting from the company's mission and values needs hands-on skills for working with AI. Building those skills around a structure called the 4D Framework (Delegation, Description, Discernment, Diligence) is the purpose of a Claude Academy offering for owners and employees alike. Its title is "AI Fluency for small businesses."